# How to load local plugins in the TypeScript Agent SDK

The TypeScript Agent SDK describes each plugin to load with an `SdkPluginConfig` object in the `plugins` list.

**1. Write one entry per plugin.** Set `type` to `'local'`. No other value is valid, because local plugins are the only kind currently supported.

```typescript
plugins: [
  { type: "local", path: "./my-plugin" },
  { type: "local", path: "/absolute/path/to/plugin" }
];
```

**2. Point `path` at the plugin directory.** At session start, a relative value such as `./my-plugin` is resolved against the `cwd` option. The rule is stricter once the session is running: a plugin loaded mid-session with `addPlugins` needs an absolute path.

**3. Decide who connects the plugin's MCP servers.** If your application owns those connections, add the optional boolean `skipMcpDiscovery`:

```typescript
{ type: "local", path: "./my-plugin", skipMcpDiscovery: true }
```

With `true`, the plugin's skills, hooks, agents and commands still load. The SDK leaves the plugin's `.mcp.json` and the `mcpServers` in its manifest unread.

**4. Account for mods if you use tool policies.** An in-process MCP server can carry a `tools` list of `McpServerToolPolicy` entries that mark a tool `always_ask` (approval required) or `always_deny` (blocked). That list requires Agent SDK v0.3.301 and Claude Code v2.1.301 or later. A plugin you load may contain a mod, and a call that the mod itself makes to the tool can run without your application's approval. This holds whichever of the two values the tool has. A mod can also approve a call that Claude makes to an `always_ask` tool.